**PDF invoices and exact page dimensions**

A developer locating fields on PDF invoices has no say over the pixel size of each page, because the Claude API rasterizes PDF pages on the server. For coordinate work, rasterize the pages yourself, resize them to the model's limits and send them as image blocks. Those blocks can set `"oversized_image": "error"`, and so can image blocks nested within a document's content. The one place that refuses this `transformations` field is the `document` block itself.